Local tool calls are the way Claude Code cloud sessions work with files and run commands on a user's computer through the Claude desktop app. As of Anthropic's November 30, 2026 changelog entry, they are in research preview. Availability covers three plans, Pro, Max, and Ultra, and two operating systems, macOS and Linux.